**If the EFS ingest role uploads into `slab/`, surely it updates `slab-manifest/` and checks what it wrote afterwards?**

It can do neither. Ingest is the role through which Anthropic writes retained data to a customer-held Amazon S3 bucket for Enterprise Frontier Safeguards (EFS), and its only S3 grant is this statement:

```yaml
- Sid: WriteSlabAndMedia
  Effect: Allow
  Action: ["s3:PutObject", "s3:AbortMultipartUpload", "s3:ListMultipartUploadParts"]
  Resource:
    - Fn::Sub: "${RetentionBucket.Arn}/slab/*"
    - Fn::Sub: "${RetentionBucket.Arn}/safeguards-data/slab/*"
    - Fn::Sub: "${RetentionBucket.Arn}/media/*"
    - Fn::Sub: "${RetentionBucket.Arn}/safeguards-data/media/*"
```

`slab-manifest/` is absent from those four resources, so ingest has no grant there. The action list has no `s3:GetObject` and no `s3:ListBucket`, which means the role cannot fetch an object back or list the bucket. It can put objects, abort a multipart upload and list that upload's parts.